**The ~10K-token mark for tool schemas**

Around 10K tokens of tool schemas is the point past which deferring tools on the Claude API often becomes worth it. Agents connected to MCP servers get there quickly. A small tool set has less to gain; a claims agent with a dozen tools trimmed only 429 tokens this way in the Claude Cookbook's cost optimization guide, published August 9, 2026. The mechanism in both cases is the same: tools marked `defer_loading: True` stay out of the prefix until Claude loads them through the tool search tool.